The destructor `~ClassName()` and the finalizer `!ClassName()` are the two cleanup members of a C++/CLI `ref class`. C# triggers the destructor through `Dispose()` or a `using` statement. The garbage collector calls the finalizer if Dispose wasn't called. Pattern 4 in the Zoom plugin's Windows Video SDK guide defines both on its wrapper class, with the stated goal of guaranteeing native resource cleanup.

```cpp
~ManagedWrapper();       // Destructor (IDisposable.Dispose)
!ManagedWrapper();       // Finalizer (destructor fallback)
```